**The final change in Okta**

An online retailer's rollout is almost done. The inventory connector's entry is filled in, and new Claude Desktop sign-in settings are reaching laptops. Caleb, the Okta administrator, asks what is left for him and when to do it.

His part is the last setup step for **Auto-connect with your identity provider** (`oauth.enterpriseManaged`), which in Claude Desktop 20.10192.0 or later signs users in without a click to a managed MCP server set to **Bring your own client**. He waits until every device has the Claude Desktop sign-in settings, which use either `inferenceIdpOidc` or `bootstrapOidc`. Then, at the identity provider, he lets that sign-in client request access to the connector's service without a client secret.

In Okta, this means registering the `inferenceIdpOidc` or `bootstrapOidc` client as an AI agent with **Client ID only**.